**Why would Claude Desktop decline to save a memory, and does memory cost us extra tokens?**

Both points trace to one feature. Claude Desktop v20.12914.0 (2026-12-31) added an automatic safety check of what Claude saves to memory in the Claude tab for third-party (3P) deployments. Anything that fails the check isn't saved. Each save is checked up to twice, and those checks use tokens of one of your organization's most capable models, so there is a token cost.

A second case can also block a save. Where the `skillScanningEnabled` setting is `true`, a memory that couldn't be checked isn't saved either. On such a deployment, a missing memory can mean a failed check or a check that couldn't be done.